Assuming that any Opus model can guide any Sonnet model, a developer on a solar-panel quoting tool sets Claude Opus 4.8 to coach an agent running Claude Sonnet 5.6. The call is refused.

The coaching role belongs to the advisor in Claude's advisor tool (beta, type `advisor_20260301`), consulted mid-generation by the executor model. Family names do not determine which pairs are valid. Claude Opus 4.8 (`claude-opus-4-8`) and Claude Opus 4.7 (`claude-opus-4-7`) can advise seven executors: Opus 4.8, Opus 4.7, Opus 4.6, Sonnet 5, Sonnet 4.6, Haiku 5.5 and Haiku 4.5. They are not accepted by Sonnet 5.5, Sonnet 5.6, Opus 5, Opus 5.5, Opus 5.6, or any Fable or Mythos executor in the compatibility lists.

That mismatch causes the `400 invalid_request_error`. The developer can switch the advisor to `claude-opus-5-5`, which Sonnet 5.6 accepts, or run the agent on Sonnet 5.